**Our offboarding job revokes by access token. Safe for customers who linked under `org:billing_attribution`?**

Not for them. Normally, sending a `token` to the Claude Platform OAuth revocation endpoint (`https://auth.claude.com/v1/oauth/revoke`) ends the whole connection. An access token from a connection approved with the deprecated `org:billing_attribution` scope is the exception: the request ends that single token and leaves the connection in place.

To end one of these connections, send `connection_id` (its `ocon_` ID) or `user_profile_id` (the `uprof_` ID, which ends all of your app's connections on that profile). Expect a second difference afterward: when such a connection has ended, an access token from it might still work until it expires. Claude Platform OAuth is in beta, and `billing:attribution` is the scope to use now.